# How to Assemble a Category Memo with diligence-issue-extraction

Step 5 of the diligence-issue-extraction skill, part of the corporate-legal plugin in Anthropic's claude-for-legal repository, turns findings from a virtual data room (VDR) into one memo per category. The instructions to Claude run as follows.

1. **Group and sort.** Group findings by diligence request list category, then sort each category by severity.
2. **Open with the header and notice.** The work-product header differs by the user's role. The notice beneath it says that output derived from VDR materials inherits their privilege and confidentiality status, and that distribution beyond the privilege circle can waive privilege. It directs that the memo be stored with the matter's privileged files and that distribution decisions be made deliberately.
3. **Fill in the template.** It records documents reviewed, coverage, counts by severity, the one thing the deal team needs to know, the findings, and the gaps:

```markdown
# Diligence Issues: [Deal code] — [Category]

**Documents reviewed:** [N] of [M] in category
**Coverage:** [All | >$X threshold | Top N]
**Findings:** [N]🔴 [N]🟡 [N]🟢

---

### Bottom line

[🔴 N blocking · 🟠 N high · 🟡 N medium] — [the one thing the deal team needs to know]

---

[Each finding in house format]

---

## Gaps

- [Request list item with no responsive document]
- [Document referenced but not in VDR]
```

4. **End with the next-steps decision tree.** Five default branches are available: draft the X, escalate, get more facts, watch and wait, and something else. They are a starting point to be customized to what the extraction produced, and the lawyer picks among the options.
5. **Offer the dashboard when it applies.** The trigger is more than about 10 issues or a request from the user. The offer covers counts by severity, counts by house category, and a sortable grid of issues showing materiality, category and VDR source.